A developer starting a physics problem solver in Python wants the model to deliberate on hard questions without a hand-set reasoning allowance, and needs a working request to begin from.

Adaptive thinking fits: Claude determines when and how much to think, and an effort level steers the depth. With the Anthropic Python SDK and Claude Opus 5.6, the call is:

```python
client = anthropic.Anthropic()

client.messages.create(
    model="claude-opus-5-6",
    max_tokens=16000,
    thinking={"type": "adaptive"},
    output_config={"effort": "high"},
    messages=[{"role": "user", "content": "..."}],
)
```

The `thinking` argument carries only the type, with no `budget_tokens`. Effort goes inside `output_config`, and `high` is an example value to compare against other levels on the solver's own evaluations. The `max_tokens` value of 16000 covers thinking and the response text together. The student's question replaces the `...` in `messages`.